**"NaN proportions" in spatial deconvolution**

"NaN proportions" is a troubleshooting entry in the spatial deconvolution reference of the scvi-tools skill in Anthropic's bio-research plugin. It concerns the cell type proportions estimated for each spot, which the DestVI deconvolution workflow retrieves from the trained spatial model:

```python
proportions = spatial_model.get_proportions()
```

If these values are NaN (not a number), the document names missing cell types as the cause. The fix it gives is to ensure that all expected cell types are present in the single-cell reference.